How often a harness edits earlier turns determines how many extra output tokens Claude Fable 5.2 spends when invalid thinking is discarded. The worst case is losing earlier thinking on every single turn: in Anthropic's testing of that scenario, the model thought again and its output token count went up. This trade-off applies to anyone who has the Messages API drop those blocks by setting the beta field `thinking.block_binding.prefix_mismatch_behavior` to `"drop_block"`, which uses the `thinking-binding-controls-2026-08-01` header.